# What `unrestricted` does and doesn't tell you about a Claude Platform user profile

Suppose `GET /v1/user_profiles/{id}` returns this for one of your end customers (other fields omitted):

```json
{
  "type": "user_profile",
  "id": "uprof_011CZkZCu8hGbp5mYRQgUmz9",
  "enforcement_status": "unrestricted",
  "enforcement_actions": []
}
```

The same two enforcement fields appear in create, update and list responses. They describe enforcement actions, the restrictions and bans that Anthropic places on a profile.

**What the value says.** The profile shows no open action. With a ban open, the status would be `banned`. With at least one open action and no ban among them, it would be `restricted`.

**It doesn't promise that requests will be served.** Anthropic can refuse a request carrying this ID for a reason that the enforcement fields don't show. To ask Anthropic about such a refusal, supply the request ID along with the user profile's ID.

**It's less conclusive on one platform.** On Claude Platform on AWS, the enforcement fields don't always report actions.

**It doesn't reflect your own decisions.** `enforcement_status` is set by Anthropic. If you suspended the customer yourself, that belongs in a separate field, `external_user_details.account_status`, which you write with an update. In the Python SDK:

```python
client = anthropic.Anthropic()

client.user_profiles.update(
    profile_id,
    external_user_details={"account_status": "suspended"},
    metadata={"trial_cohort": ""},
)
```

The empty string in that call also removes the `trial_cohort` metadata key. Because the two fields are separate, a profile can read `unrestricted` while your `account_status` says `suspended`.